**The `page` parameter of List Telemetry Destinations**

`page` is the optional string query parameter that selects a page of results from the Claude API's List Telemetry Destinations endpoint (`GET /v1/organizations/telemetry_destinations`). It takes an opaque cursor, which you copy from the `next_page` field of a previous response. It is not a page number that you count up yourself. Omitting `page` returns the first page. In the example, the shell variable `NEXT_PAGE` holds the earlier `next_page` value.

```bash
curl -G https://api.anthropic.com/v1/organizations/telemetry_destinations \
    --data-urlencode "page=$NEXT_PAGE" \
    -H 'anthropic-version: 2026-10-21' \
    -H "Authorization: Bearer $ANTHROPIC_API_KEY"
```